The `managed-agents-2026-04-01` header is required on requests that use session threads, the threads in which each agent of a Claude Managed Agents multiagent session works. It is a beta header, the kind that opens up experimental features and new model capabilities before they join the standard API. Within the Managed Agents API, session threads are always on, and their status is beta for every model.